**The `agent` argument on `client.beta.sessions.create` (Claude Managed Agents, Python SDK)**

The `agent` argument of `client.beta.sessions.create` accepts two forms. A plain string uses whatever the agent's latest version is. A dictionary with `type`, `id` and `version` pins the session to that exact version.

```python
# latest version
client.beta.sessions.create(agent=AGENT_ID, environment_id=ENV_ID)

# exact version
client.beta.sessions.create(
    agent={"type": "agent", "id": AGENT_ID, "version": version},
    environment_id=ENV_ID,
)
```

`AGENT_ID` is the agent's `id`, and `ENV_ID` is the `id` of the Environment, the container template the agent runs in. The pinned form suits a controlled comparison between prompts.